Pointing a code-review agent at the auth module takes one awaited call once its Claude Managed Agents (beta) session is running. The words of the request go into a text block, the text block goes into the `content` of an event, and the event goes into an `events` array addressed to `session.id`. The event type is `user.message`, and the TypeScript SDK method that sends it is `client.beta.sessions.events.send`:

```typescript
await client.beta.sessions.events.send(
  session.id,
  { events: [{ type: "user.message", content: [{ type: "text", text: "Review the auth module" }] }] },
);
```